Which of the team's environments already includes pandas? Rafael, a data analyst at an agricultural co-op, has been answering that from memory and from old chat messages.

He can check through the Claude API instead. In the sample response of the beta List Environments endpoint, `GET /v1/environments`, the environment carries a `config.packages` object with `"type": "packages"` and a separate array for each package manager:

```json
{
  "apt": [],
  "cargo": [],
  "gem": [],
  "go": [],
  "npm": [],
  "pip": [
    "pandas",
    "numpy"
  ],
  "type": "packages"
}
```

The six arrays are `apt`, `cargo`, `gem`, `go`, `npm` and `pip`. In this example, from an environment named `python-data-analysis`, only `pip` has entries, `pandas` and `numpy`, and the other five are empty. Rafael can go through the response's `data` array and look for `pandas` in `config.packages.pip`.